**Q: I'm new to admin work on Claude Tag. Claude reported "request blocked: this Google credential only works for requests to Google API hosts". What do I actually do about it?**

Start by asking what Claude was trying to reach. If the target is a Google API, check the host Claude used. A Google Cloud identity connected through Claude Tag's federated agent access has its credential attached only to `googleapis.com`, its subdomains, and subdomains of `clients6.google.com`, so compare the host in the request against those. If the target isn't a Google API, the Google Cloud identity is the wrong connection for that request, and the request needs a different connection.